**Q: Zoom Meeting SDK: how do I specify which meeting to open, and where do I get the value?**

Set `ZOOM_MEETING_NUMBER`. In the Meeting SDK environment-variables reference of the Zoom plugin for Claude, part of Anthropic's knowledge-work-plugins repository, this `.env` key identifies the meeting to join or start.

The reference gives three places to find the number: the Zoom meeting invite, the Zoom web portal, or the Meetings API. Its requirement is listed as "Per flow", which differs from the plain "Yes" given to the app credentials `ZOOM_SDK_KEY` and `ZOOM_SDK_SECRET`. The meeting passcode is held in a separate, conditional key, `ZOOM_MEETING_PASSWORD`.